**Field notes: triaging a Zoom Meeting SDK for Web error by its number**

Anthropic's knowledge-work-plugins GitHub repository holds a directory, `partner-built/zoom-plugin`, containing the Zoom plugin. It is a Claude plugin for planning, building and debugging Zoom integrations, and one file in its meeting-sdk skill is an error-code reference for the Zoom Meeting SDK for Web. The reference opens with a lookup that turns a number into a category.

| Range | Category |
|---|---|
| 0-2 | General/Success |
| 3000-3999 | Meeting Validation |
| 4000-4999 | Connection Status |
| 6000+ | System/Service |
| 10000+ | SDK Version |
| 13000+ | Simulive |

Three codes from the meeting validation range show how the category narrows the search and the exact code finishes it.

Two of them concern the SDK Key, which the reference also calls the Client ID. A key that is invalid yields `3704` API_KEY_INVALID, and the task is to verify the SDK credentials in Marketplace. A key that has been deactivated yields `3710` API_KEY_DISABLED, which has two possible remedies: re-enabling the key in Marketplace or creating a new app.

The third concerns the meeting password. `3004` WRONG_MEETING_PASSWORD means the password is incorrect, and the reference says to verify the password parameter. Its name depends on the view in use. Client View, which joins with `ZoomMtg.join`, takes `passWord` with a capital W. Component View, which joins with `client.join`, takes `password` in lowercase.